Kenji, a project coordinator at an engineering firm, has been told to get sign-off from "whoever manages Laura's team." He has never met Laura, does not know which office she works from, and has no address to write to.

The UKG Anywhere plugin for Claude handles this through `ukg-directory-skill`, shown as UKG Directory. It answers directory questions from UKG: who someone is, their employment details, their work location, their work email, and who reports to whom. Team rosters and org charts are included, so Kenji can find Laura's manager, see who else is on the team, and get a work email for his request. The skill is read-only, which means that it looks up directory information and does not change it. If Kenji notices an outdated work location, this skill will not edit the record.